Marcus teaches a course on CI security and wants a real example for two classic mistakes: a user-supplied string that a command misreads, and a user-supplied name that decides where files land on disk.

He picks `bump-plugin-shas`, the GitHub composite action in `anthropics/claude-plugins-community` that clones external plugins at a new commit in order to validate them before updating their pinned SHAs. According to its README, the action addresses both mistakes.

For the first, all shell interpolations, meaning the places where a value is inserted into a command, are quoted with `--` markers. For the second, the clone target path is index-derived and never name-derived: the directory a plugin is cloned into comes from the entry's index, so the plugin's name plays no part in choosing it. The README counts both measures as part of the posture shared with step 30 of `validate-plugins`.